An on-call site reliability engineer restarts a server while it is partway through handling an automated bug fix. He wonders whether the work is lost, and whether repeated notifications about the same error will set off duplicate attempts.

With the sentry-autofix quickstart in anthropics/claude-quickstarts, neither happens, because the host server stores nothing. The state lives in the Claude Managed Agents session: its metadata says which Sentry issue it is for, and its event log says how far the fix got. Webhook retries don't start a second fix. A host that restarted mid-fix picks the session back up the next time the issue is delivered, or when someone runs `npm run fix` for it. To resume without waiting for a delivery, he passes the issue's short ID:

```bash
npm run fix -- SHOP-1A
```